**Tab jumps past the buttons in Safari**

Owen runs a small bakery and keeps his wholesale price list as a Claude artifact. Working by keyboard in Safari, he opens it from the conversation and presses Tab, expecting to step through the buttons at the top of the panel. The outline never lands on them.

In Safari, Tab can skip buttons and links. When that happens with Claude artifacts, Option+Tab is the key to press instead. It moves focus, the spot where the next key press goes, onto the controls that Tab passed over.

With Option+Tab, Owen moves through the header buttons of the artifact panel beside his conversation, and Return or Space presses the one he lands on. The substitute is needed only when Tab is actually skipping controls; if plain Tab already stops on buttons and links, he can keep using it.